**Q: Who can toggle Claude inside Academy for our org, and where?**

On a Team or Enterprise plan, that control belongs to the organization's Primary owner and to anyone with the Owner role. The setting is named "Claude in Academy", and you find it under Admin settings > Claude Academy. It can be changed whenever you like. What it governs is whether your members get the Claude-powered features of Claude Academy (academy.claude.com), meaning questions to Claude about their lessons and the tools that diagram a passage or quiz them on it. If you hold neither of those two roles, ask the Primary owner or an Owner to make the change.